Accumulate-and-reconcile is the pattern for handling live previews in Claude Managed Agents (beta): create an empty buffer on `event_start`, append text from each `event_delta`, then discard the buffer and render the buffered event with the same `id`. The pattern depends on a per-connection guarantee with two parts. A connection emits at most one `event_start` for a given `event_id`, and the buffered event is the last thing that connection delivers for that `id`. If the turn errors or is interrupted, the buffered event may never arrive; close the preview at `span.model_request_end`.